Connectors let Claude work directly with your systems during the design spec workflow in Claude Cowork, and you add one for each tool you want Claude to use. Slack gives Claude the project channel and DM threads where decisions were made. Notion lets it pull the meeting notes and PRD draft and write the finished spec back to the project page. Figma, which is optional, lets it reference exploration frames and pull screenshot annotations into the spec. You control permissions and access.